**Redeeming a Claude gift subscription from the email or link**

A Claude gift subscription is redeemed in four steps when the recipient starts from the gift email or gift link. The recipient opens the email or link, clicks "Redeem your gift," signs in to a Claude account, and confirms redemption. Someone who has no Claude account yet creates a new one at the sign-in step. Redemption works only on the web, not in the Claude mobile app.